**Q: My software vendor's contract limits what they'd owe me to three months of fees. I gather Anthropic's contract-review example treats that kind of clause as serious, yes?**

It does. In the worked SaaS example for the contract-review skill in Anthropic's Small Business plugin, a liability cap, meaning the ceiling on what the vendor must pay, is a red flag to push back on before signing when it is limited to fees paid in the three months preceding the claim. The fictional customer pays USD 2,400 a year, so three months comes to USD 600. If a vendor data breach exposed client data, recovery would stop at USD 600 regardless of actual damages. The example calls that inadequate for a consulting firm handling client information. It is a sample review and states that it is not legal advice.